**Q: What's "context anxiety" in Claude agents, and what happened to Anthropic's fix for it?**

The term describes behavior that Anthropic saw in an agent it built for long-horizon tasks: Sonnet 4.5 would wrap up prematurely as it sensed the context limit approaching. Anthropic addressed this by adding resets that cleared the context window. With Opus 4.5 the behavior was gone, and the resets built to compensate had become dead weight in the agent harness, the scaffolding of loop, tools and context management around the model. Anthropic's April 2, 2026 article on harness design used the episode to show that assumptions about what Claude can't do need re-testing as capability changes.